Each time Lena, an analyst at a grocery delivery startup, opens a session with her agent, she pastes in the same sentence asking for the order report. Now that the sessions will start without her, she needs somewhere to put that sentence.

In Claude Managed Agents (beta), the place is the `initial_events` array of a Create Deployment request (`POST /v1/deployments` on the Claude API). These events are sent to each session immediately after it is created, so they supply the task. Lena's instruction becomes an event of type `user.message`, whose `content` array holds a text block:

```json
"initial_events": [
  {
    "type": "user.message",
    "content": [
      {"type": "text", "text": "Compile yesterday's orders into report.md."}
    ]
  }
]
```

The array needs at least 1 event and accepts at most 50. The `text` value cannot be empty. Every session created from the deployment receives the same events.